**How do I actually apply the unified HIPAA configuration, and can I roll back if something breaks?**

You can't roll back. Settings start turning off the moment you confirm, and earlier ones aren't restored automatically, so pick a quiet time and have an Owner available to turn features back on.

For a Claude Enterprise organization moving from chat only or from Claude Code and Cowork (local mode), the Primary Owner, with a verified email address, does this:

1. Go to Organization settings > Data and privacy and select Apply unified HIPAA configuration.
2. Review the changes. Download the Implementation Guide, plus the Business Associate Agreement (BAA) if none is on file, for legal and compliance review.
3. Select Apply unified HIPAA configuration, which accepts Anthropic's updated BAA.